**I've never learned NRQL. Does that rule me out of using the New Relic connector for Claude?**

It doesn't. The New Relic connector for Claude accepts both ways of asking for data. People who already write NRQL, the query language used with New Relic, can run their queries directly through the connector. People who don't can ask a question in plain language and let Claude turn it into NRQL. A team with mixed experience can therefore use the same connector: one engineer supplies an exact query, and another describes the data they want in a sentence and leaves the translation to Claude.